**Comparison: Claude 3.5 Sonnet and Claude 3 Haiku in Cove's architecture**

Cove, a visual workspace where AI answers appear as cards, needed both advanced reasoning and fast response time. The Cove case study on claude.com describes the dual-model architecture that the team used to balance the two.

| | Claude 3.5 Sonnet | Claude 3 Haiku |
|---|---|---|
| Role | Much of the core reasoning | Real-time interactions where speed and cost are key |
| Tasks | Interpreted user input and decided how to respond, edited and manipulated workspace items, generated new content | Provided contextual suggestions as users worked, generated low-latency responses for dynamic interface updates |
| Example | Determined the initial cards, content and other visual elements for a new project | Might suggest relevant columns or points to expand as a user edited a table |

The two models ran in sequence. Mike Chu, co-founder and engineering lead, explained, "After Claude 3.5 Sonnet generates an answer, we immediately trigger Claude 3 Haiku for quick suggestions, creating a seamless experience for users."

Chu also commented on how Claude 3.5 Sonnet handled instructions. Having worked with many different models, he said that sometimes a point comes where a model just stops listening, however the request is phrased. Of Claude 3.5 Sonnet he said that "it keeps listening and follows instructions more reliably."

The case study lists three outcomes of integrating Claude. Cove achieved optimal performance by pairing best-fit Claude models to different use cases, saw response times 30% faster than with previous solutions, and improved response accuracy and context understanding.